**The `container` field in programmatic tool calling**

`container` in a Claude API response returns the container ID along with an `expires_at` timestamp. Programmatic tool calling, where Claude's code calls your tools (code execution version `code_execution_20260120` or later), uses the same containers as code execution. Each request gets a new container unless you reuse an existing one. To keep state, pass the ID back on the next request, for example `container="container_xyz789"` in the Python SDK's `client.messages.create`.

```json
"container": {
  "id": "container_xyz789",
  "expires_at": "2026-01-20T14:30:00Z"
}
```